**Q: Anthropic invoices us for our Claude API usage. How much time should I budget for review of our Linked billing app, and for later redirect URI edits?**

You don't need to budget review time. When an organization has invoiced billing, meaning Anthropic invoices it for its API usage, Anthropic doesn't review its Linked billing app at publishing. Later edits are exempt as well: no change to the live app starts a review.

That differs from other organizations in the Claude Platform OAuth beta. Their apps are reviewed when published, and changing a live app's name, logo, homepage, or redirect URIs sends it to review again. For your organization, none of those edits does.